# Design note: downloads and automatic updates in Claude Desktop v7.37095.0

**Scope.** This note lists what the release of 2026-11-24 changed about fetching and updating software, for a team that runs Claude Desktop as a third-party (3P) deployment.

**Plugin list request (3P).** Local Code sessions began requesting Anthropic's plugin list from `api.anthropic.com` within ten minutes of starting.

**Plugin updates (3P).** Local Code sessions also began updating plugins automatically from marketplaces that have auto-update on in Claude Code. Updated hooks and MCP servers run from the next session without asking, and a withdrawn plugin can be removed along with its saved data. Entries in `allowedPluginMarketplaces` aren't affected.

**Controls.** Any one of these settings stops both the request and the automatic plugin updates:

| Setting | Value |
|---|---|
| `disableAutoUpdates` | `true` |
| `disableNonessentialTelemetry` | `true` |
| `userPluginMarketplacesEnabled` | `false` |

**App updates on macOS (3P).** Where Claude was installed from the PKG of this release or a later one, updates install for standard users with no administrator prompt. `disableAutoUpdates` stops them, and a configuration server, where one is in use, must send that key too.

**Python desktop extensions (all deployments).** The app downloaded packages and Python again after this update because it now kept them in Claude's data folder. Until a computer reaches a package index and Python downloads, such an extension can fail to install, reinstall or start.

**Version lookup.** Administrators of SSH hosts gained a file for scripts at `https://downloads.claude.ai/releases/win32/x64/<desktop-version>/claude_code_version`. Its single line gives the bundled Claude Code version for releases from 6.28899.2 on, and it reads the same for every platform.